`demand-received`, a skill in the litigation-legal plugin of Anthropic's claude-for-legal repository, triages inbound demand letters but does not make the matter-creation call. A matter is a dispute entered in the plugin's portfolio log. On the question of whether a demand should become one, the skill surfaces a recommendation, and the user decides. This appears among the skill's stated limits on what it does.